**Tabnine across the software development lifecycle**

Tabnine, an AI coding assistant, supports developers in various parts of the software development lifecycle, and Anthropic's case study attributes that range to Claude's versatility. One part of the job is helping developers understand the codebase they are working with. Tabnine also takes on tedious tasks: generating tests, refactoring, and migrating code to new versions or new languages.